When automated review flags possible misuse, a platform on Claude Models on Google Cloud (Google managed) replies by writing a file. With Enterprise Frontier Safeguards (EFS, beta) in this environment there is no Safety Cases API to call, so the platform investigates and stores its answer in the same bucket as `review-responses/CASE_ID.json`. `CASE_ID` comes from the finding's `id`, a UUID that lacks the `rvc_` prefix. Letting more than 7 calendar days pass without responding means Anthropic may take action on what EFS calls a Safety Case.